Two different IDs sit on a work item that a Python webhook handler claims from the queue of a self-hosted Claude Managed Agents environment (beta). The item's own ID is at `work.id`, and the ID of its session is nested at `work.data.id`. To execute the item, send both along with the environment ID, environment key and `work.secret`:

```python
worker = client.beta.environments.work.worker(workdir="/workspace")
await worker.handle_item(
    work_id=work.id,
    environment_id=environment_id,
    session_id=work.data.id,
    environment_key=environment_key,
    work_secret=work.secret,
)
```

The awaited method, reached through an `anthropic.AsyncAnthropic` client, is `handle_item()`.